`sub` and `iss` are two claims that Okta fills in on the access token of a service app using the `client_credentials` grant, as in Workload Identity Federation with the Claude API. The `sub` claim holds the application's Client ID, for example `0oa1b2c3d4e5f6g7h8i9`. The `iss` claim holds the issuer URL of the authorization server, for example `https://acme.okta.com/oauth2/aus1a2b3c4d5e6f7g8h9`.